`cache_missed_input_tokens` accompanies the `model_changed`, `system_changed`, `tools_changed` and `messages_changed` results of Claude API cache diagnostics. The integer approximates the number of input tokens located after the divergence point, which indicates how much cacheable prefix was lost. It is derived from byte lengths before tokenization, so it serves as a measure of magnitude and is not a billing number. Its value can differ from `usage.input_tokens` and is occasionally larger.